# Post-incident review: a Claude Enterprise group report that was wrong three ways

**Summary.** A weekly job used the Admin API to list the groups of a Claude Enterprise organization and print the custom roles attached to each. One run omitted groups, showed a populated group as having no roles, and then crashed.

**Finding 1: only the first page was read.** The job looked for `has_more`, as it does for members. Group and custom-role lists use an opaque cursor: each response carries `next_page`, which goes back unchanged as the `page` parameter, and the listing is finished only when `next_page` is `null`.

**Finding 2: `null` was converted to an empty list.** A group's `role_ids` field holds the IDs of its attached custom roles. The value `[]` means that none are attached. The value `null` means that role data was temporarily unavailable, so the read was degraded and has to be retried.

**Finding 3: a 404 ended the run.** The job resolves each role ID to a name and permissions through the custom role endpoints, `GET /v1/organizations/rbac_roles/{rbac_role_id}` and its `/permissions` path. Groups are shared across the parent organization, but every organization has its own role catalog. One ID belonged to a sibling organization under the same parent, and fetching such a role returns 404 for the caller's key.

**Open question: coverage.** The job's key was issued for one organization and holds `read:rbac_groups`, so it reaches the groups available to that organization. A group belongs to the parent organization and all organizations beneath it. If the report must show every group, it needs a key that works across all organizations.

**Actions.** Follow `next_page` to the end, retry on `null`, record a 404 role ID as unresolved and continue, and state the key's reach in the report header.